"Just message me one new credential and I'll put it on both clusters," an engineer at an online pharmacy-finder app tells his manager after a leak cut Claude off from the store lookup tools.

Replacing a leaked connect token for an MCP tunnel in Claude Enterprise works differently. A connect token is what a cluster or host uses to connect to the tunnel, and the job is divided by role. The Owner creates a token under **Connect tokens** on the tunnel's page for each cluster or host that used the leaked one, so two clusters get two tokens. The Owner sends them through the company's secrets manager, and the engineer deploys each one. If the tunnel's certificate authority (CA) was revoked, the engineer replaces that CA once the new tokens are deployed.